# The Life of a Message Batch in the Claude API Rust SDK

A message batch is a group of message requests that a program submits together to the Claude API's Message Batches API and collects later. In the Rust SDK, the feature is reached from the client with `client.messages().batches()`. The handle this returns has four methods that cover the life of a batch: `create`, `retrieve`, `results` and `cancel`.

The first stage is submission. A program passes its collection of `BatchCreateRequest` values to `create` and gets the batch back:

```rust
let batches = client.messages().batches();
let mut batch = batches.create(requests).await?;
println!("Created {}", batch.id);
```

Here `requests` is the collection, and each entry in it pairs a `custom_id` (a label that the program chooses) with the parameters for one message.

The second stage is waiting, and it may be long. Processing can take up to 24 hours, so `batch.id` should be stored as soon as `create` returns. Every other method takes that ID. A call to `batches.retrieve(&batch.id).await?` fetches the current state of the batch, including its `processing_status`.

The third stage begins once the status is `MessageBatchProcessingStatus::Ended`. At that point `batches.results(&batch.id).await?` yields a stream of result lines. Their order is not tied to the order of submission, so the `custom_id` on each line is what links an answer to its request.

The fourth method sits outside this sequence. When the work is no longer wanted, `batches.cancel(&batch.id).await?` cancels the batch.